When you connect Claude Code to a cloud service through the Model Context Protocol (MCP) and the service gives you a choice of transport, pick HTTP. The alternative to avoid is Server-Sent Events (SSE), a transport that has been deprecated for remote MCP servers. The advice applies wherever an HTTP server is available. A service that publishes nothing but an SSE endpoint can still be added to Claude Code, although the transport it relies on carries the deprecated status.